**Rule R4: below-level scaffolds**

Rule R4 in the social studies reference of Anthropic's `k12-lesson-differentiation` skill governs scaffolds, the supports given to students working below proficiency level. It states that the goal is "to preserve productive struggle, not eliminate it." Scaffolds support thinking without revealing answers or collapsing the historical or civic reasoning that the standard requires. R4 supplies a test: does the scaffold leave the disciplinary thinking to the student, or does it perform that thinking for the student? A support that does the thinking itself is not a scaffold under this rule.